**`anthropic-version` on Get Federation Issuer**

`anthropic-version` is an optional string header accepted by the Claude API's Get Federation Issuer endpoint, which retrieves a registered external OIDC identity provider by its `fdis_...` ID. The example request sends the value `2026-10-21`:

```bash
curl https://api.anthropic.com/v1/organizations/federation_issuers/$FEDERATION_ISSUER_ID \
    -H 'anthropic-version: 2026-10-21' \
    -H "Authorization: Bearer $ANTHROPIC_API_KEY"
```

The bearer value must be an OAuth access token with the `org:admin` scope, as Admin API keys are not accepted.